**Review comment: a cached Okta token in a long-lived Python service**

The pull request connects a service to the Claude API with Workload Identity Federation, where an Okta access token is exchanged for a short-lived Anthropic access token. The function `fetch_okta_token` calls Okta's token endpoint and returns the token string. The author calls it once at startup:

```python
okta_token = fetch_okta_token()
provider = lambda: okta_token
```

**Requested change.** The Anthropic Python SDK invokes the provider whenever the Anthropic access token nears expiry. This lambda would return the startup token on every one of those calls for as long as the process lives. A provider should return a fresh Okta token per call and should not hold one indefinitely. Passing the function directly fixes it:

```python
import os
import anthropic
from anthropic import WorkloadIdentityCredentials

client = anthropic.Anthropic(
    credentials=WorkloadIdentityCredentials(
        identity_token_provider=fetch_okta_token,
        federation_rule_id=os.environ["ANTHROPIC_FEDERATION_RULE_ID"],
        organization_id=os.environ["ANTHROPIC_ORGANIZATION_ID"],
        service_account_id=os.environ["ANTHROPIC_SERVICE_ACCOUNT_ID"],
        workspace_id=os.environ.get("ANTHROPIC_WORKSPACE_ID"),
    ),
)
```

Calls to `client.messages.create(...)` need no edits.

**Follow-up for sibling services.** Searching other repositories for `identity_token_provider` will find only Python code. TypeScript services spell the option `identityTokenProvider`, and C# capitalizes it as `IdentityTokenProvider`. PHP shortens it to `identityProvider`. In Go the call is `option.WithFederationTokenProvider()`, Java uses `IdentityTokenConfig`, and Rust uses `.identity_token()`. Wherever the option accepts a token provider, the same refresh behavior applies, so those providers deserve the same check for caching.